**Q: If I give a background subagent a rest-of-session permission in Claude Code, that only covers that subagent, right?**

No, it covers more than that. Background subagents surface every permission prompt in your main session. When you answer one with a choice that outlasts the single tool call, such as a grant for the rest of the session, Claude Code applies your answer to the whole session. Your main conversation is included.

So read a lasting grant as a decision for the session as a whole, even though the prompt names one subagent as the asker. If you don't want a particular call to go ahead, press Esc, which denies that one tool call without stopping the subagent.